Working in Manual mode because she likes to see each step, a graduate student named Ingrid notices that Claude Code read a documentation page without asking. She never approved that site and wonders whether a setting is broken.

Nothing is broken. Claude Code skips the prompt for WebFetch, its tool for looking things up on web pages, for a built-in set of preapproved documentation domains. It also skips the prompt in `auto` and `bypassPermissions` modes.

To require the prompt anyway, Ingrid adds an `ask` rule for the domain to a settings file:

```json
{
  "permissions": {
    "ask": ["WebFetch(domain:example.com)"]
  }
}
```

The preapproved set doesn't carry over to the shell. Sandboxed Bash commands don't inherit it, so a fetch that went through without a prompt doesn't mean a sandboxed `curl` command can reach the same site.